A team lead at a two-person agency is writing a cheat sheet for a new hire. Three chores come up in each client project: setting up the backend services at the start, pushing resources live, and looking at crash data afterward. She would rather list short ready-made names than write out a sentence for each chore.

The agency builds on Google Firebase, and the Firebase plugin for Claude Code includes built-in prompts, which are named prompts that come with the plugin. Its marketplace listing gives three:

```
firebase:init
firebase:deploy
crashlytics:connect
```

The first, `firebase:init`, sets up services. The second, `firebase:deploy`, deploys resources. The third, `crashlytics:connect`, gives access to crash data; its prefix is `crashlytics`, not `firebase`. These built-in prompts are an addition to free-form requests, so the new hire can also type something like "Deploy my Firebase hosting configuration".